# Worked example: scopes for managing Zoom Phone call pickup groups

Suppose a developer is building an app that manages Zoom Phone call pickup groups and has chosen the `:admin` variants of Zoom's granular OAuth scopes, which are scope strings listed endpoint by endpoint. The scope names here come from the granular scopes reference of the partner-built Zoom plugin in anthropics/knowledge-work-plugins. Every one also exists with `:master` in place of `:admin`.

**Step 1: show what exists.** Listing group call pickup objects has a resource name of its own, `list_call_pickup_groups`. Fetching one group by ID uses `call_pickup_group` instead, so an app that does both collects two read scopes.

**Step 2: change the group.** Adding a group call pickup object is a `write` on `call_pickup_group`, updating the group call pickup information is an `update`, and deleting group call pickup objects is a `delete`.

**Step 3: change who belongs.** Membership has a third resource, `call_pickup_group_member`. Listing members is a `read`, adding members is a `write`, and removing members is a `delete`.

The resulting set covers all eight Group Call Pickup endpoints:

```text
phone:read:list_call_pickup_groups:admin
phone:read:call_pickup_group:admin
phone:write:call_pickup_group:admin
phone:update:call_pickup_group:admin
phone:delete:call_pickup_group:admin
phone:read:call_pickup_group_member:admin
phone:write:call_pickup_group_member:admin
phone:delete:call_pickup_group_member:admin
```

The first line serves the list of groups, and the second serves the lookup by ID. Lines three to five add, update and delete the group itself. The last three list, add and remove its members.